Leila is modeling a browser agent's form-filling calls in a strictly typed language for a warehouse ordering tool. She first declared the value as text, and she is unsure whether a quantity or a yes/no choice would break that assumption.

Either could. In the Claude Messages API, `BrowserFormInputInput` is the input of the browser `form_input` action, and it has three fields. `target` is a `BrowserRefTarget`, an element identified by reference. `value` is a `BrowserFormInputValue`, the value to set. `tab_id` is optional.

`BrowserFormInputValue` can be a string, a number or a boolean, so Leila's type needs all three cases. A quantity can arrive as a number:

```json
{
  "target": {"type": "ref", "ref": "ref_7"},
  "value": 12
}
```

Her boolean case handles checkboxes, which `form_input` sets with a boolean.